**Same script, same key: fine on my laptop, refused from the agent's sandbox**

*I wrote a helper that calls the Claude API. It runs on my machine, but it gets an error when my agent runs it in Claude Managed Agents. Is the key broken?*

Your key may be perfectly valid. In Claude Managed Agents (beta, header `managed-agents-2026-04-01`), the Claude API rejects some calls because of where they come from: a cloud sandbox with `limited` networking. The rejection can happen with a valid key and with `api.anthropic.com` among the allowed hosts. Whether a call is affected depends on what it does and which Claude organization owns the key. To keep an affected call working, move it out of the sandbox.